"Privacy First" is a best practice in the Form Completion Assistant use case of the partner-built Zoom plugin (anthropics/knowledge-work-plugins). It applies to co-browsing, in which a support agent sees a customer's form, and to masking, which hides a field's contents from that agent. The practice has three rules: mask fields by default and unmask them only if absolutely necessary, show clear indicators when fields are masked, and get consent before starting the session.